Delegated review is how SEP-2133 (created 2025-01-21) handles official Model Context Protocol (MCP) extensions, meaning the optional protocol additions maintained by MCP maintainers. The proposal chose not to require core maintainer review for them. Its reasoning was that core maintainer review was already a long process, often taking months, and that delegating review lets extensions evolve autonomously without being bottlenecked on it. SEP-2133 is a Final proposal kept as a historical record; authoritative requirements are in the current MCP specification.